**I've deployed plenty of MSIX apps, so I was planning to swap our Windows users from the regular Claude Desktop package to the offline one tonight with no prep. Anything I'm missing?**

One step comes first: back up user data. On Windows, administrators of Claude Desktop on third-party (3P), which is Claude Desktop with a managed configuration for third-party inference, should make that backup before replacing the standard package with the offline package. The order matters, so schedule the backup ahead of the swap on each device that already has the standard package.

Tell users not to run Claude Setup (`Claude Setup.exe`) on devices that you manage. It is an interactive installer for a single device, whereas managed Windows devices should get the `.msix` package or the offline installer.